**Q: Am I right that the Crossbeam Skills plugin for Claude only writes emails to partners?**

No, partner outreach is one of five revenue workflows that Crossbeam Skills covers. According to its Claude marketplace listing, the plugin brings three kinds of information from Crossbeam into revenue work: partner overlap, co-sell context and ecosystem signals. The workflows that receive this information are co-sell plays, ecosystem-qualified prospecting, account briefs, pipeline prioritization and partner outreach. A partnership or go-to-market team can therefore use the plugin to choose prospects, brief on an account or rank a pipeline as well as to draft messages.